**Can two teammates each file a limit increase request today?**

*My colleague and I own different services on Claude Models on Google Cloud (Anthropic managed), in one organization. We'd both like the reply, too.*

Combine your needs into one request, because an organization can send only one every 24 hours. Click **Request higher limits** at the top right of the Claude Console's Rate limits page to open the form. **Contact email** takes one address, and Anthropic Support replies there, so pick who receives the answer.

The form isn't usable for an organization with HIPAA readiness enabled, a zero data retention (ZDR) arrangement, or customer-managed encryption keys (CMEK) turned on. In those cases the page shows **Contact sales** or sending produces an error, and the route is your Anthropic account representative or sales.